To begin chatting with Claude through Messages.app on a Mac, a user sends themselves an iMessage, but this comes only after configuration. Beforehand, the terminal must have Full Disk Access, a permission granted in macOS System Settings, and the user must go through the guided setup that `/imessage:configure` launches. That sequence is the post-install procedure for the iMessage plugin for Claude Code.